**Q: I'm new to Zoom development. How many ways are there to authenticate, and how do I pick one?**

The authentication reference in the general skill of the Zoom plugin (partner-built/zoom-plugin in Anthropic's knowledge-work-plugins GitHub repository) lists three methods for Zoom APIs and SDKs, each tied to a use case. OAuth 2.0 covers user-authorized access, where your app acts on behalf of a user. Server-to-Server OAuth covers server-side automation that runs with no user interaction. SDK JWT is the method for authenticating the Meeting SDK and the Video SDK.

To choose, ask who or what is acting. An app working for a person who grants permission uses OAuth 2.0, an unattended server-side job uses Server-to-Server OAuth, and an app built on either SDK uses an SDK JWT.